`AGENT_RUNTIME_ARN` should be defined in the Makefile and supplied as a runtime environment variable, according to LEARNINGS.md in Anthropic's archived riv2025-long-horizon-coding-agent-demo. The value is constructed from `AGENT_RUNTIME_ID` and the AWS account ID:

```makefile
AGENT_RUNTIME_ARN = arn:aws:bedrock-agentcore:$(CF_REGION):$(AWS_ACCOUNT_ID):runtime/$(AGENT_RUNTIME_ID)
```

The variable is then added to the `launch` and `update-runtime-env` targets. The fix ends with removing all hardcoded fallback strings, which in `bedrock_entrypoint.py` point at the original author's account and runtime ID.